**Q: I've already connected Daloopa and S&P Global to Claude. Is Web Search mandatory too before it can build a financial model?**

Web Search is optional for this task. What it adds is current market context and historical scenario precedents, which Claude can then incorporate into the analysis. Claude Academy's example shows two uses. The user asked Claude to search the web for healthcare SaaS customer concentration benchmarks, to learn whether roughly 40% of revenue coming from the top three customers was typical or concerning for the sector. The user also asked for recent healthcare SaaS growth trends to stress-test a 35% growth assumption. Enable Web Search when your questions depend on that kind of outside context.